A travel-booking assistant builds its tool list from plugins that finish loading in a different order on each server. The developer notices that `search_flights` sometimes comes before `book_hotel` and sometimes after, and plans a sorting layer so that Claude's earlier reasoning survives from turn to turn.

Preserved thinking on the Claude API does not need that layer. When a thinking block (the model's reasoning from an earlier turn) is sent back, the API runs a prefix check, which confirms that the conversation before the block is unchanged. The check compares the `tools` array as a set keyed by tool name. Two requests with the same tools in a different order therefore match, and the replayed thinking blocks remain valid. The condition is that the tools themselves are unchanged: only their positions in the array may differ.